**Which funds can pay for linked billing usage?**

*I'm writing onboarding text for customers who will link their Claude Console organization to our product. What exactly can their usage be paid from?*

Four sources can pay for usage under linked billing, the beta feature in which Anthropic bills your customer's organization directly for Claude requests that your platform marks as customer-paid:

- Credit the customer purchased, which is its prepaid balance
- The customer's invoice, if it's billed monthly
- Billing corrections from Anthropic
- Credits written into the customer's agreement

Mention in your text that some promotional credits can't be used for linked usage, and note that Anthropic may update this list as its credit programs change.